**Weird one: my Managed Agents transcript shows a tool call failing with an error, I was never prompted, and the agent just carried on. The tool's policy is `auto`. Bug?**

Check the tool-use event first, because this matches a server-side denial. Under the `auto` permission policy in Claude Managed Agents, the server can refuse a call itself. The event then has `evaluated_permission === 'deny'`, and `evaluation.evaluated_permission.reason_code` is `'high_risk'` or `'indeterminate'`.

A denial of this kind does not pause anything. The agent receives an error tool result, and the session keeps running instead of waiting for your client, which explains the missing prompt. Only calls with `evaluated_permission === 'ask'` wait for a `user.tool_confirmation`. To see these denials in TypeScript, log them from your tool-use handler:

```ts
if (event.evaluated_permission === 'deny') {
  console.log(event.id, event.evaluation)
}
```